A connection to api.pagespool.com is made by Pagespool for Graphviz, the first of two items shown under "What's included" on a plugin page in the Claude marketplace. The second item there is tournament-bracket-maker. The plugin that bundles this pair is Tournament Bracket Maker, which lets a user hand Claude a set of teams or players and receive a printable bracket.